Roofing crews use a dispatch assistant that should check conditions at a job site before confirming a shift. It runs on Claude Mythos 5.2, which returns a 400 when `tool_choice` is `{"type": "any"}` or `{"type": "tool", "name": "..."}`, so the developer cannot compel the lookup.

The replacement in the Claude API, on any model that rejects forced tool use, has two parts. First, set `tool_choice` so that Claude decides:

```json
{"type": "auto"}
```

Then put the expectation in the prompt, for example "Use the get_weather tool to answer".

Second, verify the result. Because `auto` does not guarantee a call, the code must check that one was made and retry if it wasn't. For the dispatch assistant, that means looking for a `tool_use` block for `get_weather` in the response and sending the request again when it is absent, before any shift is confirmed.